**Q: My RAG answers never match the reference text word for word. Would the Claude Cookbook's model-graded evaluation fail them all?**

No. The LLM judge (a model that grades another model's answers) in the Cookbook RAG guide's end-to-end evaluation of July 2, 2024, was Claude 3.5 Sonnet, and it graded on substance rather than wording. An answer that was phrased differently, or that added detail without contradicting the Correct Answer, was marked correct. Two things earned an incorrect verdict: omitting a critical piece of information and contradicting the Correct Answer. For example, a more concise answer with the right image limits passed, while an answer on Bedrock setup failed because it skipped installing and configuring the AWS CLI.